**`prepare_image` and the zoom-tool prompt layout**

`prepare_image` pre-resizes each image for the Claude Cookbook's Python zoom-tool loop. The prompt is a single user message: the question, then each image as a base64 `image/png` block preceded by a size label. It closes with a note that pixel coordinates start at (0, 0) top-left, x grows rightward, y grows downward, and the zoom tool is for small details like legends, axis labels and closely spaced values. `pil_to_base64` encodes the image.

```python
views = [prepare_image(image) for image in originals]
for i, view in enumerate(views):
    label = f"Image {i}" if len(views) > 1 else "The image"
    content.append({"type": "text", "text": f"\n{label} is {view.width}x{view.height} pixels:"})
    content.append(
        {
            "type": "image",
            "source": {
                "type": "base64",
                "media_type": "image/png",
                "data": pil_to_base64(view),
            },
        }
    )
```